**I'm defining table columns for Bundle attachments pulled from the Claude Tag API. Will every row have a channel ID?**

No. Each target in a Bundle's target list has a `type`, an `id` that starts with `btgt_`, and `created_at`. It then carries either `slack_channel_id` (type `slack_channel`) or `slack_workspace_id` (type `slack_workspace`). A workspace attachment looks like this:

```json
{
  "data": [
    {
      "type": "slack_workspace",
      "id": "btgt_011CZkZuMc3dVk7xQpGw9StZ1CZkZxRe6gTk9uNyVs4adJ",
      "slack_workspace_id": "slws_011CZkZnWa7xPc3uJfZe5LgT",
      "created_at": "2026-09-12T08:17:02Z"
    }
  ],
  "next_page": null
}
```

The list is paginated, with the items in the `data` array and a `next_page` field beside it, so read every page. The Claude Tag API is in beta and available to Claude Enterprise organizations only.